The Zoho Books plugin for Claude can create sales and purchase transactions. Its Claude marketplace listing names four document types: invoices, quotes, sales orders and purchase orders. Claude builds each one from the details that the user shares in the chat. The user then reviews the documents in Zoho Books before sending them, so a review step comes between creation and sending.